**Troubleshooting: the agent talks, but its tool call hangs**

*Applies to:* self-hosted Claude Managed Agents on the development Docker Compose stack, where workers run each session's tools in a sandbox container.

*Symptom:* the agent's reply arrives, but the tool call it started never finishes. Two situations look like this from the chat, and the workers' log is the first thing to read:

```bash
docker compose logs sandbox
```

**Situation A: no worker is polling the environment.** Look for workers that exited with a message naming `CMA_DOCKER_SOCKET`. That message means the worker couldn't reach the socket of the Docker daemon. Give `CMA_DOCKER_SOCKET` your daemon's socket path in `.env`, then run `docker compose up -d` from the terminal reserved for Compose.

**Situation B: the workers are running, but all are occupied.** The pool has 10 workers, with one session's container per worker at a time. Workers are assigned when a session is created, so a session that nobody has messaged can occupy one for as long as an hour. When the whole pool is in use, other sessions' tool calls wait. Count the containers:

```bash
docker ps --filter label=cma-server.sandbox
```

If 10 are listed, free some capacity. In the terminal where the `ant` CLI targets your server, press Ctrl+C to leave the chat, archive each session you don't use, and reconnect to the waiting one (its ID is in `SESSION_ID`):

```bash
ant beta:sessions archive --session-id <session-id>
ant beta:sessions connect "$SESSION_ID"
```

The pending call finishes once a worker takes the session.